# How to Review a lead-finder Prospect List: Four Checkpoints

These checkpoints come from the instructions that the lead-finder skill, in Anthropic's Small Business plugin, gives Claude for building a small business owner's prospect list.

**1. Ground the customer profile in records, then invite correction.**
Claude is to work out who the best customers are from the owner's own data. The skill's example reads 340 QuickBooks customers, ranks them by value, compares quartiles, describes the best and worst groups and asks, "Does that match?" The owner replies, "Yes — but over 15 buildings they go to the big regional firms." Corrections like that are the owner's job; inventing the profile is not.

**2. Verify that each company is alive.**
An association roster should not be taken at face value, because directories go stale. Before adding a company, Claude confirms that it still exists and looks active. This protects the first ten rows, the only ones with a chance to earn trust, since three consecutive bounced calls lead an owner to drop the list.

**3. Trim to forty to sixty rows.**
Every row needs a reason to call, and the rows are sorted by score. Claude reports what it cut and why. A list of around five hundred rows returns the qualification work to the owner, who opens it once, cannot tell where to begin, and leaves it closed afterward.

**4. Get a yes before touching the CRM.**
The CRM is the owner's live customer database. Claude states exactly what will be created, including the tag and a confirmation that nothing existing changes, and then waits for approval. Creating the records and mentioning it afterward is the failure to avoid. An unwanted bulk import of 47 companies and 39 contacts takes hours to unwind, and the owner has no undo button within reach.